Grant guidelines from arts foundations run to dozens of pages, and a grant-finder site for small nonprofits offers a "key points" button for each one. Many visitors press it on the same popular grant, so the site's developer wants one complete call that summarizes the text without paying full price for it each time.

Automatic prompt caching on the Claude API does this with one extra field. In the TypeScript SDK the whole call is:

```typescript
const response = await client.messages.create({
  model: "claude-opus-5-6",
  max_tokens: 16000,
  cache_control: { type: "ephemeral" },
  system: largeDocumentText,
  messages: [{ role: "user", content: "Summarize the key points" }],
});
```

Here `largeDocumentText` holds the guidelines as the system prompt, the user message carries the instruction, and the top-level `cache_control` makes the API cache the last cacheable block. The first press is charged in full. Repeat presses cost less for the cached portion, with cache read prices set per model.